# What the Casework Commands Do and Leave Undone in Claude for Law School Clinics

Each casework command in Claude for Law School Clinics, a plugin in Anthropic's anthropics/claude-for-legal repository, comes with a documented limit. The table compares them.

| Command | Provides | Limit |
|---|---|---|
| `/client-intake` | Structured intake with practice-area templates, cross-area issue spotting, conflict flags and triage | It doesn't decide whether to take the case. |
| `/draft [doc]` | Jurisdiction-aware first drafts, such as asylum applications, eviction answers, protective orders and demand letters | It doesn't produce final work product. |
| `/memo` | IRAC-scaffolded case analysis with research gaps flagged | It scaffolds the analysis and doesn't write it. |
| `/research-start [issue]` | Research roadmap of statutes, case law areas and Westlaw search terms | It gives leads, not authoritative citations; students verify everything. |
| `/status [audience]` | Client-facing, internal or court-ready case status summary | It files nothing. |
| `/client-letter [type]` | Appointment confirmations, document requests, brief updates | It gives no substantive advice. |
| `/client-comms-log [case]` | Append-only per-case log of calls, emails, letters and in-person contacts | It stores no substantive legal analysis. |
| `/deadlines` | Cross-case rollup, warnings at 14, 7, 3 and 1 days, overdue flags | It doesn't calculate deadlines from triggering events. |

IRAC stands for issue, rule, application and conclusion, a structure for legal analysis.

Two of these limits say where the remaining work goes. Substantive advice to a client belongs to `/status client` or to a conversation rather than to `/client-letter`. Deadline arithmetic belongs to the student, who does the math per local rules; `/deadlines` then tracks the date.